**Claude Code exits at startup with an existing claude.ai login**

A claude.ai login that worked earlier can cause Claude Code to exit at startup after an administrator deploys an organization restriction. This happens when the credential in use belongs to an organization the administrator did not list, and being signed in beforehand gives no exemption. New claude.ai logins to an unlisted organization are met with an error too. The list in question is the `forceLoginOrgUUID` setting, which accepts an array, so adding the missing organization's ID there keeps the login allowed.

```json
{
  "forceLoginOrgUUID": ["xxxxxxxx-xxxx-xxxx-xxxx-xxxxxxxxxxxx", "yyyyyyyy-yyyy-yyyy-yyyy-yyyyyyyyyyyy"]
}
```